**My test user signed in with Claude successfully, but there's no connection for them. Doesn't every sign-in create one?**

No. In the Sign in with Claude beta, Anthropic makes a sign-in connection, the record of a lasting link between your app and the user's Claude account, only when the user signs in and approves offline access. Offline access is the permission that lets your app keep its access. A sign-in without it creates no connection, so check whether your test user approved it.

Once a connection exists, the tokens from that sign-in belong to it, and so do the tokens from every later refresh. To get a connection for your test user, have them sign in again and approve offline access.